"Skills explained," a guide from Anthropic, draws a line between Skills and subagents by what each is used for. Skills, which are folders of instructions, scripts and resources that Claude loads when relevant to a task, are for teaching expertise that any agent can apply. Subagents, which are specialized assistants available in Claude Code and the Claude Agent SDK, are for cases that need independent task execution with specific tool permissions and context isolation.